Grace teaches a night class in web development and is building a demo: a bot that answers from plain text help articles and shows a small card under each claim with the quoted passage and the article's name. She needs to know which fields feed that card.

The Claude API's citations feature, supported on all current Claude models, supplies them. A citation object has a `type`, the `cited_text` taken from the document, and the `document_title` of the cited document. For a plain text document the `type` is `char_location`. The Claude Cookbook's Python example, which uses `claude-sonnet-5-5`, printed these three fields for one citation:

```json
{
  "type": "char_location",
  "cited_text": "Once your order ships, you'll receive an email with a tracking number. ",
  "document_title": "Order Tracking Information"
}
```

In Python, Grace reads them as `citation.type`, `citation.cited_text` and `citation.document_title` from the `citations` list of a text block.